Halfway through a Google Colab session, a hobbyist named Rafael sees a block of warning text saying a secret does not exist, and he assumes the data download has failed. He is following the Claude Cookbook tutorial "Claude RAG agents with LangChain v1" (March 14, 2024), and the Python cell he ran loads the agent's knowledge source:

```python
from datasets import load_dataset
dataset = load_dataset("jamescalam/ai-arxiv2-chunks", split="train[:20000]")
dataset
```

The `split="train[:20000]"` argument selects the first 20,000 rows of the training split. The message concerns `HF_TOKEN`, a Hugging Face access token. Authentication is recommended but optional for public models and datasets, so a missing token produces only a `UserWarning`. The tutorial's own run, with `datasets==2.16.1`, showed that warning, downloaded the data and reported `num_rows: 20000`. To authenticate anyway, Rafael can create a token in his Hugging Face settings, set it as a Colab secret and restart the session.